A systems administrator at a hospital network has just finished setting up the link between Claude and her organization's Workday account. Her manager asks whether each new Workday agent released later will mean another installation project.

With Sana from Workday, the connector listed in the Claude marketplace, new agents can travel over the connection that already exists. As Workday adds agents, admins can make them available in Claude through the connector already in place. The step belongs to admins, so in this case it is the administrator who would make a newly added Workday agent available to staff working in Claude. She can tell her manager that the Sana from Workday connector she has set up is the route those future agents will use.